**Q: Is the full setup wizard the only thing in the Claude for M365 install plugin? I just need the manifest file, and our Azure admin wants a link to approve the app.**

A: The `claude-for-msft-365-install` plugin has a separate slash command for each of those jobs, run from inside Claude. This one generates a customized add-in manifest XML:

```
/claude-for-msft-365-install:manifest
```

This one generates the Azure admin-consent URL for the add-in's app registration, which is the link your admin is asking for:

```
/claude-for-msft-365-install:consent
```

The interactive `/claude-for-msft-365-install:setup` wizard is the broader option: it provisions cloud resources, handles admin consent and writes the manifest when you deploy the Office add-in through a third-party platform.